**Q: For computer use on Claude Fable 5.2 through Microsoft Foundry, can I just rename the tool type and keep my screen dimensions in the entry?**

Renaming alone isn't enough. On every platform except Amazon Bedrock, Microsoft Foundry included, Claude Fable 5.2 answers a `tools` entry of type `computer_20251124` with a 400 error. Its replacement is the `computer_toolset_20260801` toolset, which is declared differently: drop the beta header, and send the entry without a `name` or display dimensions.

```json
{"type": "computer_toolset_20260801"}
```

After changing the declaration, update your agent loop for the toolset as well. Amazon Bedrock deployments are the only ones where Claude Fable 5.2 still accepts the earlier tool.